**Register, download, apply, activate: an EFS bucket through the Admin API**

Registering a Google Cloud bucket, fetching its Terraform file, applying that file and activating the bucket make up the Admin API route to customer-owned storage in Enterprise Frontier Safeguards (beta). The first and last actions are API calls, but the download still happens in the Claude Console. In the Python SDK, with an `org:admin` access token in `ANTHROPIC_AUTH_TOKEN` and `ANTHROPIC_API_KEY` unset, registration looks like this:

```python
import anthropic

client = anthropic.Anthropic()

storage = client.beta.organization.external_storage.create(
    display_name="Claude retention",
    provider_config={
        "type": "gcp",
        "project_number": "123456789012",
        "bucket_name": "acme-claude-retention",
        "region": "us-east5",
    },
)
```

The Console-only route is download, apply and test.